**Q: First time doing this. Can I push the Claude Desktop change from our cloud provider to Claude Enterprise to the whole company at once?**

Roll it out in stages instead. Deploy the new policy or profile to a few computers on each operating system you support, and then to the rest.

An extra check applies if the policy or profile sets `allowedWorkspaceFolders`, a list that limits which folders the migration brings over. On those first few computers, open a migrated project, open a session in it, and confirm that their files are there before continuing. The check matters because changing or removing the list afterward doesn't bring back folders the migration left out; users have to attach them again. As part of the rollout, send users the steps they need to follow.